The command `/claude-api hillclimb` is the entry point to the hill-climbing workflow for Claude-powered apps. Hill-climbing here means improving an app in repeated rounds, each measured against an eval that stays fixed. Every round runs the eval, examines the failures, and makes a change in the codebase before the next run. The workflow expects an eval to exist already. It proceeds through its steps in order, and the developer signs off on a plan before the improvement loop begins.